**Cookies that cannot be refused on Anthropic websites**

Authenticating a user, keeping a site secure and remembering site preferences are part of the basic functionality of Anthropic's Services, and the cookies that handle them cannot be declined. Even the record of a visitor's choice to opt out of cookies is a site preference of this kind. Anthropic calls this group Necessary cookies, one of its three cookie categories alongside Analytics and Marketing.